# Troubleshooting prefilled responses on the Claude API

Prefilling is the practice of supplying the beginning of the `Assistant` turn in the format you want. On models that support it, the technique skips the friendly preamble Claude would otherwise write and enforces your structure. Two situations can confuse developers who rely on it.

## The response seems to be missing its opening tags

**Symptom:** An application prefills the `Assistant` turn with this text:

```xml
<report>
    <summary>
        <metric name=
```

The response then starts mid-tag:

```xml
"total_revenue">$842,567.00</metric>
```

**Cause:** Nothing has gone wrong. On a model with prefill support, Claude continues from the end of the prefilled text and does not restate it.

**Fix:** Treat the prefill and the response as two halves of one document, and join them before reading the result as XML.

## The application is moving to a newer model

**Situation:** A prompt that depends on a prefill is being switched to a Claude 4.6 model, a later model, or Claude Mythos Preview.

**Cause for concern:** Prefilling is unsupported on all of these.

**Fix:** Remove the prefilled `Assistant` text and control the format another way. One option is structured outputs, the Claude Platform feature for JSON that follows a schema, on models that support it. The other is to state the format requirements in the system prompt. For an XML report like the one above, system prompt instructions can describe the required structure and ask Claude to begin directly with `<report>`.